**What element type goes in `Messages` for a beta batch request?**

*Experienced Go dev, new to Claude. I'm declaring the conversation slice up front for a batch that uses a beta feature. Should it be `[]anthropic.MessageParam`, like in the regular batch code?*

Declare it with the beta type. A batch sent through `client.Beta.Messages.Batches` in the Claude Go SDK describes each request with `BetaMessageBatchNewParamsRequestParams`, and that struct's `Messages` field holds `BetaMessageParam` values:

```go
var conversation []anthropic.BetaMessageParam
```

`MessageParam` belongs with the standard `MessageBatchNewParamsRequestParams`, used by `client.Messages.Batches`. The `Beta` prefix therefore reaches all the way down, from `BetaMessageBatchNewParams` at the top, through each `BetaMessageBatchNewParamsRequest`, to the individual messages.